At a small startup, Diego has been planning to keep a hand-written description file next to each Python function he exposes to an AI model, listing its inputs and purpose. He already expects those files to drift out of date whenever someone edits a function.

The Python SDK for the Model Context Protocol (MCP), version 2.4.0 or higher, spares him that chore. Its `MCPServer` class reads Python type hints and docstrings and generates tool definitions from them automatically. A tool, in MCP, is a function the LLM can call with user approval. Diego creates the server like this:

```python
from mcp.server import MCPServer

mcp = MCPServer("weather", version="1.0.0", subscriptions=False)
```

He then puts his effort into accurate type hints and clear docstrings on his tool functions, which keeps the tools easy to create and maintain.